Claude Cowork, which gives Claude access to local files and lets it complete tasks autonomously, "is great for being a personal agent," said Steve Klementowski, Cyera's VP of AI. His colleague Joe Tustin, Principal Technologist for Applied AI, said more teamwork requires different functionality, such as a team agent. Tustin pointed to people who support executives: their agents produce a lot of work, and he asked what happens when such a person goes on vacation and their laptop is no longer open.